Lucía teaches coding at an adult evening school. Most of her students speak Spanish at home, one speaks a regional language with few speakers, and the homework is in Python. Her students have been translating their questions into English before asking Claude.

Claude can chat in languages other than English. It has extensive training in English and performs well in many other common languages, so students can try asking in their own language. For less common languages, Claude has some ability to communicate, which is a more limited level, so the student with the regional language should expect less. Claude also has extensive knowledge of programming languages, which fits the homework. Students can select a preferred language in their Claude settings; the Help Center article "How to use Claude in your preferred language" gives the instructions.